A graduate student in urban planning, Tobias, had thirty Firefox tabs open on zoning reports and wanted to know what an AI assistant could actually reach in his browser. Firefox Control, a plugin in the Claude marketplace, is an MCP server, where MCP stands for Model Context Protocol. According to its listing, it gives AI assistants access to four things in Firefox: tab management, browsing history, page search, and the text content of webpages. The link between the assistant and the browser is a local MCP connection. For Tobias, that means an assistant could list his tabs, look through his recent history, search inside a report, and read a page's text, provided he has granted consent for that page's domain.